# Worked example: splitting a BigQuery skill that has grown too long

Suppose that a BigQuery skill keeps everything in SKILL.md, its main instruction file, and that the body is nearing 500 lines. The skill-creator skill in Anthropic's financial-services GitHub repository (financial-analysis plugin) says to stay under 500 lines and to split content out when approaching the limit, in order to minimize context bloat.

**Why the length matters.** Skill-creator describes three loading levels, together called progressive disclosure. The name and description (about 100 words) are always in context, the SKILL.md body (under 5k words) loads when the skill triggers, and bundled resources load as Claude needs them. That last level is unlimited, since scripts can run without being read into the context window. Material moved from the body into a bundled file is therefore no longer loaded on every trigger.

**The split.** The guide's "Domain-specific organization" pattern leaves overview and navigation in SKILL.md and gives each domain a file in `reference/`:

- finance.md: revenue, billing metrics
- sales.md: opportunities, pipeline
- product.md: API usage, features
- marketing.md: campaigns, attribution

With this layout, a user's question about sales metrics causes Claude to read only sales.md. A skill with variants is treated the same way. In the guide's cloud-deploy example, which has aws.md, gcp.md and azure.md, choosing AWS means that only aws.md is read.

**The links.** SKILL.md must now mention all four files and describe clearly when each should be read, so that the reader knows they exist and when to use them. Every one links directly from SKILL.md, which keeps references one level deep.

**The last check.** If finance.md or any of the others exceeds 100 lines, it gets a table of contents at the top, which shows Claude the file's full scope during a preview.